**New to Microsoft Foundry here. Anything to set up before our Anthropic-hosted deployment accepts user profile IDs we created earlier?**

Confirm the link between organizations. A user profile is the record, identified by a `uprof_` ID, that lets Anthropic tell one end customer's traffic from the rest. A Microsoft Foundry deployment hosted on Anthropic checks that ID on every request. The check can fail when the organization that holds your Foundry resource isn't linked to the organization that created the user profile.

In that case the request returns a `400` error of type `invalid_request_error`, even though the ID is well formed. A malformed ID produces the same status and error type, so rule out both causes when you debug.